**Worked example: a worktree session in Claude Code 2.1.327**

Suppose a developer has two neighboring folders, `app` and `lib`, and launches Claude Code 2.1.327 from `app`. The `--worktree` flag starts the session in a worktree, and `--add-dir` adds a folder.

```bash
claude --worktree --add-dir ../lib
```

The path is relative and points beside the launch folder. The Bash sandbox is therefore given that `lib` folder, not one beside the worktree.

Now suppose the developer adds the parent folder:

```bash
claude --worktree --add-dir ..
```

This path lies above the launch folder. In some starts of this kind, the Bash sandbox gets only the worktree, and the same holds for a `--bg` background session.

During the session a path asks for permission. Version 2.1.327 changed what counts as inside a working directory, so some paths now prompt. If a path is a symbolic link, it may be refused, because path checks now refuse some links.

The developer works in auto mode, where a safety check decides some commands, and has the allow rule `Bash(pnpm dlx *)`. Auto mode ignores that rule because it runs any package, and the safety check decides. A path or version form of a previously ignored rule, such as `/usr/bin/npm run:*`, is ignored as well.

Finally, a subagent launched without a model is resumed by a sibling subagent's message after the developer ran `/model`. It stays on the model it started on. It follows the session's permission settings, so it may ask, or be refused where nobody can answer.